**A teammate told me the smallest possible request for heating up Claude's prompt cache is one output token. True?**

Zero is allowed, and it's the better choice. Some applications warm the cache with `max_tokens: 1`, but on the Claude Messages API you should prefer `max_tokens: 0` whenever the request permits it. Nothing is generated, which brings three benefits: you have no one-token reply to throw away, you are billed for no output tokens, and the purpose of the call is unambiguous. A cache write is still charged if the prefix isn't already cached.

The exception is requests that can't use zero. It is rejected with `stream: true`, `thinking.type: "enabled"`, `output_config.format`, a `tool_choice` of type `tool` or `any`, and inside Message Batches.